Setting access by custom role is an option that Anthropic lists for Enterprise plans, and it is done in Organization settings > Roles. It sits alongside the "Chat and Cowork unified (beta)" setting under Capabilities, which covers the whole organization. Both controls govern unified Claude, the single place for chat and Cowork that was announced in public beta on October 8, 2026.